**Retry limits and scope upgrade tracking in MCP clients**

Retry limits and scope upgrade tracking are two safeguards that the Model Context Protocol (MCP) authorization specification, version 2026-07-28, recommends for step-up authorization, the flow in which a client requests an access token with more scopes. Clients SHOULD implement retry limits, and they SHOULD track their scope upgrade attempts. The goal is to avoid repeated failures for the same combination of resource and operation.